A logistics company builds a shipment-tracking agent on Claude Sonnet 5.5. After every carrier lookup, the loop repeats an instruction to quote times in the customer's time zone, yet some answers disregard it.

The Claude API has two cache-friendly ways to repeat a reminder in a tool loop. One is a `role: "system"` message with `clear_at: "next_user_message"`, which renders for a single turn and needs the beta `mid-conversation-system-clear-at-2026-08-21`. The other, used without that beta, is a `text` block following the `tool_result` blocks in the same user message.

Claude Sonnet 5.5 can ignore both kinds when they arrive after every tool result, so switching from one form to the other is no fix. On this model the developer should stop attaching the reminder to each result. Copies already in a conversation's history should stay in place, because deleting them makes the prompt cache miss from that point.